**Runbook: environment variables in the orchestration mode example (Python SDK, Claude API)**

Among the setup constants of Anthropic's single-file orchestration mode example, two values come from the environment. The example implements a session switch that lets the model fan tasks out to parallel subagents through a Workflow tool.

```python
DOC_TEST_MODE = bool(os.environ.get("DOC_TEST_MODE"))
JOURNAL_PATH = os.environ.get("ORCH_JOURNAL") or "orchestration_journal.json"
```

**`ORCH_JOURNAL`: optional.** Set it to choose the path of the journal file. Without it, the example falls back to `orchestration_journal.json`.

**`DOC_TEST_MODE`: leave unset.** The variable serves the automated docs harness, which needs to confirm that the file compiles and finishes quickly without performing the full orchestration. Its effect on the limits is drastic:

| Constant | Unset | Set |
|---|---|---|
| `MAX_MAIN_TURNS` | 30 | 1 |
| `MAX_SUBAGENT_TURNS` | 15 | 1 |
| `MAX_TOTAL_SUBTASKS` | 200 | 2 |

If a run ends after one turn, look for this variable in your shell first.

**Values written in the file.** The model, the effort level and the request timeout are plain constants, so changing them means editing the code:

```python
MODEL = "claude-opus-5-6"
EFFORT = "xhigh"
REQUEST_TIMEOUT_SECONDS = 600
```

**Headers.** The example places its `xhigh` effort value at the top level of each request. That placement works without a beta header, so none has to be configured for effort. The mode does rely on mid-conversation system messages, so confirm that your model and platform support them before the run.